**Slides rendered to JPEG with the pptx skill. How does Claude open them?**

Claude lists the images and hands the printed paths to its view tool. In the pptx skill from Anthropic's anthropics/skills repository, the last of the four image-conversion commands is this one:

```bash
ls -1 "$PWD"/slide-*.jpg
```

The `"$PWD"` prefix, which stands for the current working directory, makes the command print an absolute path for each rendered slide image. The skill's instruction to Claude is given in bold: "Pass the absolute paths printed above directly to the view tool." Claude therefore uses the paths exactly as `ls` printed them. This matters for the skill's required visual QA, in which Claude inspects the image of every slide.